After months of trying MCP servers on a lab workstation, an IT administrator wants to see which saved sign-ins remain, remove a stale one, and eventually wipe the lot.

Three commands in `mcpdo`, the experimental MCP Inspector connection client, cover this:

```bash
mcpdo auth/list
mcpdo auth/clear my-server
mcpdo auth/clear --all --yes
```

`auth/list` prints the stored credentials. Each carries the catalog or connection names it is "known as", and `● live` marks one that an open connection currently holds. `auth/clear` removes a single credential, identified by its store URL or its friendly name. With `--all --yes`, every stored credential is cleared. `mcpdo` shares `oauth.json` and the secret store with the other Inspector clients.